# Troubleshooting: a Claude Managed Agents deployment paused itself

**Symptom.** A scheduled deployment in Claude Managed Agents (beta) has stopped firing and shows `status: "paused"`, although nobody called the pause endpoint. A deployment is a configured instance of an agent, bound to an environment, credentials, initial events and an optional schedule.

**Cause.** A scheduled fire recorded a failed run, and that run's error auto-paused the deployment. In this case `paused_reason.type` is `"error"`, whereas a pause requested by the caller shows `"manual"`. The value of `paused_reason.error.type` identifies the problem.

| `error.type` | What happened |
|---|---|
| `agent_archived_error` | The agent was archived. |
| `environment_archived_error` | The environment was archived. |
| `workspace_archived_error` | The workspace was archived. |
| `memory_store_archived_error` | A referenced memory store is archived. |
| `vault_archived_error` | A referenced vault is archived. |
| `environment_not_found_error` | The environment no longer exists. |
| `vault_not_found_error` | A referenced vault no longer exists. |
| `file_not_found_error` | A referenced file resource no longer exists. |
| `skill_not_found_error` | A skill referenced by the agent no longer exists. |
| `session_resource_not_found_error` | A referenced resource is gone, and its kind was not reported. |
| `self_hosted_resources_unsupported_error` | The deployment configures resources, but its environment is self-hosted and cannot mount them. |
| `mcp_egress_blocked_error` | The environment's network policy blocks an MCP server host that the agent uses. |
| `organization_disabled_error` | The deployment's organization is disabled. |
| `unknown_error` | An unrecognized error caused the pause. |

The last row is a fallback variant. It matches a run whose own `error.type` is `unknown_error`, so the value itself names no specific dependency.

**What still works.** Pausing suppresses autonomous triggers only. Manual runs remain permitted on a paused deployment, so a person who needs today's output can still start a run by hand. The archived, missing or blocked dependency named by the error is the thing to investigate first.